Two assumptions can break a parser after a move to Claude Opus 5.6. One is that fields follow a set order, but optional fields in structured outputs can appear in any position, as can all fields in the input of a strict tool call. Reading by key avoids the problem. The other is that the first piece of text holds the complete result, when it may hold JSON that was never finished. The JSON output to use is in the final `text` block.